# Onboarding checklist: adding Claude to a .NET service and a Ruby app

Use this list when one company runs both C# and Ruby code and each side needs to reach the Claude API.

**1. Prefer an official client.** Anthropic's client SDKs ship with streaming, retries and error handling. C# and Ruby are both covered, along with Python, TypeScript, Go, Java, PHP and Rust; the Rust SDK is in beta.

**2. Add the packages.** The C# SDK is the NuGet package `Anthropic`, and the Ruby SDK is the gem `anthropic`.

```bash
dotnet add package Anthropic
```

```bash
bundle add anthropic
```

**3. Smoke-test the C# side.** Two namespaces are imported, and the call to `client.Messages.Create` is awaited.

```csharp
using Anthropic;
using Anthropic.Models.Messages;

var client = new AnthropicClient();
var message = await client.Messages.Create(new()
{
    Model = Model.ClaudeOpus5_6,
    MaxTokens = 1024,
    Messages = [new UserMessageParam { Content = "Hello, Claude" }]
});
Console.WriteLine(message);
```

**4. Smoke-test the Ruby side.** After the `require`, build the client from `Anthropic::Client` and read the reply from `message.content`.

```ruby
require "anthropic"

client = Anthropic::Client.new
message = client.messages.create(
  model: Anthropic::Model::CLAUDE_OPUS_5_6,
  max_tokens: 1024,
  messages: [{ role: "user", content: "Hello, Claude" }]
)
puts(message.content)
```

**5. Note the differences for reviewers.** C# names Claude Opus 5.6 as `Model.ClaudeOpus5_6`, while Ruby writes `Anthropic::Model::CLAUDE_OPUS_5_6`. In C#, the type `UserMessageParam` marks the turn as the user's, so only `Content` is set. Ruby states the role explicitly in a hash.

**6. Confirm the model is allowed.** Both tests use Claude Opus 5.6, and an organization that uses zero data retention should check the data retention requirements before choosing it.